**A teammate's Python code catches `APIStatusError` for mid-stream Claude API failures. I write TypeScript, and other teams use other languages. What are the equivalents?**

When the Claude API hits a problem after a stream has started, it sends an error event within the stream. Each SDK delivers all such events as one type, no matter what caused them:

| SDK | Type for a stream error event |
|---|---|
| TypeScript | `APIError` |
| Java | `SseException` |
| C# | `AnthropicSseException` |
| PHP | `APIStatusException` |
| Go | `*anthropic.Error` |
| Rust | `StreamError::Event` |

In TypeScript, then, you catch `APIError`. The type alone won't reveal the cause, and the HTTP status is the stream's 200 or missing. Inspect the error's `error.type`, for example `overloaded_error`, to decide how to react.